**Worked Example: Studying a Target Account with Sumble in Claude**

Suppose a user wants to understand one company and identify whom to contact there. The Sumble plugin for Claude covers this kind of research. The steps below set capabilities described in its Claude marketplace listing beside the tools whose names refer to the same subject.

**Step 1: The company.** The user begins with the organization and its technology. The listing says Sumble shows what technologies an organization uses. The tools named for this area are `SearchTechnologies`, `FindOrganizations`, `MatchOrganizations` and `EnrichOrganization`.

**Step 2: Its hiring.** Next comes the question of open roles. Sumble is described as showing which roles an organization is hiring for and as tracking hiring signals from job postings. Its job tools are `FindJobs`, `GetJobDescription` and `FindRelatedPeopleToJob`.

**Step 3: Its structure and staff.** The user then looks at who works there. Within target accounts, the listing says, team structures, reporting lines and active initiatives can all be explored, and decision-makers can be found using two criteria, job function and seniority. The people tools are `FindPeople`, `FindRelatedPeopleToPerson` and `EnrichPerson`.

**Step 4: Contact details.** To enrich a contact is to add information to it. The listing names email addresses as the information Sumble adds.

**Step 5: Keeping the results.** Finally, the user collects the company and the people into lists. According to the listing, account and contact lists can be built and managed without leaving the conversation with Claude.